**Infobip Message: an overview**

Infobip Message is a listing in the Claude Marketplace that lets users send messages through Infobip from within Claude. It covers four messaging channels: SMS, RCS, MMS, and Viber. The listing sums itself up in one line, "Send SMS, RCS, MMS, and Viber messages through Infobip in Claude", and carries an "Add to Claude" link.

The listing makes two claims about how Infobip Message works for an AI agent. The first concerns sending. The agent can send messages across SMS, RCS, MMS, and Viber through a single tool call, a tool call being the request that an agent makes when it uses one of the tools available to it. The second concerns what happens afterward. There is the possibility of getting delivery reports back, and the listing gives the purpose of these reports: they let the agent know whether the message landed. The listing presents delivery reports as a possibility, and it does not say that every message produces one.

Infobip Message provides two tools, which appear on the listing under these names:

- `check_status`
- `send`

The listing gives the names of the two tools without describing their parameters. Someone learning the product can therefore hold its outline in a few numbers: four channels (SMS, RCS, MMS, and Viber), two tools (`check_status` and `send`), and a single tool call for sending.